The private-equity plugin in Anthropic's Claude for Financial Services handles sourcing and diligence with four skills. deal-sourcing (`/source`) discovers companies, checks the CRM and drafts founder outreach. deal-screening (`/screen-deal`) gives a quick pass/fail on inbound teasers and CIMs (Confidential Information Memorandums). dd-checklist (`/dd-checklist`) produces diligence checklists by workstream. dd-meeting-prep (`/dd-prep`) prepares for management presentations and expert calls.